Turning a request written in natural language into a read-only `find` query or an aggregation pipeline for MongoDB is the job of one of seven skills in the Claude marketplace plugin MongoDB (Self-Managed MCP). Collection schema context and sample documents inform what it generates. That skill is named `mongodb-natural-language-querying`.